From his phone on the train, Abdul asks Claude to work on a folder that sits on his office machine. He linked that machine through the Claude desktop app, yet the task can't use it.

A likely reason is the Computer access setting in Organization settings, which his admin controls. In the new unified Claude experience (Chat and Cowork unified, on Enterprise plans), members can link their computers so Claude can work with local folders, local MCP servers, and applications. When Computer access is off, three kinds of task can't use a member's linked computer: web tasks, mobile tasks, and scheduled tasks.

Abdul's request came from mobile, so it is covered, and retrying in a browser or scheduling the job would hit the same limit. Admins are advised to review Computer access before turning the unified experience on.